**Namespacing in Managed Agents custom tool names**

Namespacing means prefixing a custom tool's name with the resource it works on, as in `db_query` or `storage_read`. In Claude Managed Agents (beta), use it when your custom tools, the ones your application defines and runs, span multiple services or resources. A meaningful prefix makes tool selection unambiguous as your library of tools grows.